An engineer assembling an internal comparison of Claude Platform features for an office-scheduling assistant fills in a status table. For trace export she finds two statements about HIPAA that seem to conflict: not eligible, yet some export is possible.

Both statements hold. OpenTelemetry API tracing, in which the Claude API sends spans for model requests and tool uses to a configured OTLP endpoint called a *destination*, has a HIPAA status of not eligible. Separately, HIPAA organizations can export metadata.

Her table entry can read: "HIPAA: not eligible; HIPAA organizations can export metadata." A related symptom is worth a note beside it. If spans carry no prompts or responses while the destination is set to **Full content**, the organization might have a HIPAA or FERPA data-handling restriction with Anthropic.